Translating a working cURL request, or a snippet from another language's SDK, into Java by analogy is the wrong way to write Claude Managed Agents (beta) code. A developer who knows the request shape but not the matching Java class, method, namespace or field should verify it first. The places to check are the repository of the Anthropic Java SDK (`com.anthropic:anthropic-java`) and the relevant documentation page, and a guessed binding is no substitute for either.